**What a skill is in Claude**

A skill is a folder that holds written instructions Claude can follow. Its defining property is timing: Claude reads the full instructions only when a job calls for them.

The folder has a name, and inside it is a plain text file called SKILL.md. That file explains in plain English how the job should be done. It is written in Markdown, which is ordinary text plus a few symbols, such as `#` to mark a heading and `-` to mark a list item.

At the top of SKILL.md, between two lines of `---`, are two fields. The `name` field says what the skill is called, and the `description` field says when to use it:

```markdown
---
name: day-planner
description: Use this when I ask you to plan my day.
---
```

These lines come from day-planner, a made-up example skill in the Claude Academy beta course AI Fluency for Scientists. When someone types "Plan my day.", the AI opens `day-planner/SKILL.md` and follows it. Below the top lines, the file has a `# Day planner` heading and two lists. The list under `## Steps` tells the AI to check email, check the calendar, and make one plan with a time for each thing. The list under `## Keep in mind` holds rules, among them "Don't reply to any email or change my calendar. Only make the plan."

The steps describe the work, and the rules set its priorities and its limits.